A significance level (alpha) of 0.05 accepts a 5% chance of a false positive, and it is the typical choice when testing for a difference. The test begins from a default assumption of no difference, called the null hypothesis or H0, set against an alternative, H1, that a difference exists. Once the test statistic and p-value are calculated, a p-value below alpha leads to rejecting H0 and is read as evidence that the difference is real. Anthropic's Data Analyst plugin gives Claude this framework through its statistical-analysis skill.